**Q: Am I right that the Dagster+ MCP plugin lets Claude see run logs? I keep chasing failed runs by hand and would love some help.**

You're right. Dagster+ MCP, a plugin in the Claude marketplace, gives Claude access to two things in your Dagster+ deployment: run logs and Insights. According to the plugin's listing, that access helps you trace failures and spot trends, so it applies both to chasing a failure and to looking for patterns. The tool list includes `get_run` and `get_run_logs`, along with metrics tools such as `get_job_metrics`. Once you know what went wrong, the same plugin lets you launch or rerun work from the conversation.